A student sending a first patch to Anthropic's `ant` CLI was taught to annotate generously. She puts a note above nearly every line and writes a six-line explanation over a small private helper function.

The review instructions in `REVIEW.md` of anthropics/anthropic-cli count two kinds of comment as issues to report as Important, alongside functional bugs. The first is a comment that restates the code. The second is a comment that runs past three lines on a symbol that is not public.

The three-line limit is stated only for non-public symbols, while the rule against restating the code carries no such condition. Before submitting, she deletes the notes that repeat what the lines already say and cuts the helper's explanation to three lines or fewer.